The use-case-triage skill of the ai-governance-legal plugin (anthropics/claude-for-legal) places a gate in front of an APPROVED classification, which approves an AI use case for deployment. Claude is told first to read `## Who's using this` in the practice profile, the plugin's CLAUDE.md file. If the Role there is Non-lawyer, Claude is to say: "Approving this use case for deployment has legal consequences. Have you reviewed this with an attorney?" It may not go past the gate without an explicit yes. CONDITIONAL outputs do not require the gate.